**Removing a saved card from Claude, and what can block it**

A graduate student paid for Claude Pro on the web with a parent's credit card and now has a card of his own. He wants the parent's card off the account, but it is still the one paying for the plan.

For web-purchased Pro, Max, and Ultra subscriptions, a saved card is removed in Settings > Billing by opening the three-dot menu (More actions) next to it and choosing "Remove". Two conditions prevent removal. The default payment method cannot be removed until another card is the default. A card also cannot be removed while the subscription or an unpaid invoice is still using it.

The student clicks "Add payment method" to save his own card, chooses "Set as default" from its three-dot menu, and then removes the parent's card. Removing an account's only card requires contacting the support team.